Suppose agent messages stop printing while one of your custom tools (a tool that your own code runs for the agent) generates a large report. In a Rust program for Claude Managed Agents (beta), the likely cause is the shape of the simple event loop: it deals with calls one by one and fetches no new event until the current handler returns. A person who takes minutes to approve a call has the same effect.

```rust
Some(Permission::Allow) => {
    run(&call.id, &call.name, &call.input).await?; // your helper: runs the tool, sends its result
}
```

That arm sits inside `while let Some(event) = stream.try_next().await?`, the plain stream loop.